A call that Claude Tag makes through a Google Cloud connection to create a key or token can be refused even though IAM permits it. Agent Proxy, which handles Claude's Google requests at the network boundary, rejects calls to endpoints it recognizes as creating credentials. Least-privilege IAM grants are still needed, because this best-effort check may not catch every call that creates or reads keys, passwords, or tokens. The setting behind it is **Block requests that mint new credentials**, which starts out selected when an admin connects the identity.